Someone building a first Zoom App is told to run preflight checks before reading anything about architecture, and to have a working Express + SDK Hello World, with ngrok for local development, before turning to running contexts (where the app runs, for example inMeeting, inMainClient or inWebinar). In-Client OAuth with PKCE follows, then features drawn from more than 100 SDK methods, and troubleshooting comes last. This sequence, opening with `RUNBOOK.md`, is the Quick Start Path of the zoom-apps-sdk skill in the partner-built Zoom plugin.